Working out which rate limits apply to a Zoom Video SDK account comes down to checking the plan name. If the account is on Annual Prepay Monthly Usage or on the deprecated Pay As You Go plan, the Pro limits apply. Any other Video SDK plan falls under Business+, the tier named for Business, Education, Enterprise and Partners accounts. This mapping is given by the Zoom plugin's rate limiting guide in Anthropic's knowledge-work-plugins repository.